Terminal statuses in Model Context Protocol (MCP) proposal SEP-1686 (Tasks, created 2025-10-20) are `completed`, `failed`, `cancelled` and `unknown`. A task, the state machine that tracks a wrapped request, MUST NOT transition to any other status once it holds one of these four. The `unknown` status is a fallback for unexpected error conditions, and receivers, the parties executing tasks, SHOULD use `failed` with an error message instead when possible. SEP-1686 survives as a historical record of the experimental tasks feature in the `2025-11-25` specification, and the current specification takes precedence.